**Same tool, different handling on each call**

One call to your custom export tool returns almost instantly, and the next takes minutes. The Claude API lets you treat them differently: answer the quick call normally, and answer the slow one right away with a first `tool_result` carrying `"status": "running"`. You could also do that for all of the tool's calls, or let Claude decide through an input you define, like `run_in_background`. This per-call choice, open only to custom tools and absent from tool definitions, is how async tools work.